Tariq runs a two-person web development shop in Lisbon and couldn't travel to California for an AI developer event in 2026. He had heard that Dario Amodei and Daniela Amodei sat down for a moderated talk there, and he wanted to hear it for himself without relying on secondhand summaries.

The talk he was looking for is a session from Code w/ Claude 2026 San Francisco titled "A conversation with Dario Amodei & Daniela Amodei." Ami Vora moderated it. Because the event was recorded, Tariq doesn't need to have been in the room. The session has its own page on claude.com, at https://claude.com/code-with-claude/session/a-conversation-with-dario-amodei-daniela-amodei, and that page offers a "Watch recording" option. The recordings from the event cover keynotes, demos, and conversations with the teams behind Claude, and they are ready to replay.